**A slow p99 that no prompt change fixes**

When the slowest one percent of tasks in a Claude API application stay slow after prompts and agent loops have been trimmed, the logs are worth checking for 429 responses. A task that was rejected for rate limiting and then retried spends time that has nothing to do with the model's work. Such retries can form the latency tail on their own. The remedy is rate-limit headroom: running far enough below the limits that 429 retries don't dominate the worst cases.